A Code session in Claude Desktop that hit the 5-hour usage limit and stayed open began resuming by itself at the reset, starting with v1.32352.0 (2026-08-17). That version made the behavior the default. Opting out applied to the account and was done from the limit banner, by clearing the checkbox labeled "Auto-continue when limits reset".